**Questions and answers about `apiKeyHelper` in Claude Code**

*What does the setting do?* It runs a command of yours to produce the credential that Claude Code sends with model requests. It suits dynamic or rotating credentials, for example short-lived tokens fetched from a vault.

*How is it written?* The value is a string that holds a shell command line:

```json
{
  "apiKeyHelper": "/bin/generate_temp_api_key.sh"
}
```

*Which shell runs it, and where does the output go?* Claude Code uses the system shell: `/bin/sh` on macOS and Linux, `cmd` on Windows. The output is sent in two headers, `X-Api-Key` and `Authorization: Bearer`.

*Which file can hold it?* User, project, local, or managed settings. No helper runs by default, because the key is unset.

*Why hasn't the helper in a cloned repository run yet?* In interactive sessions, a command from project or local settings waits until you accept the workspace trust prompt.

*Does it run for every request?* No. Claude Code caches the output and reruns the command after the cache lifetime. That lifetime is five minutes unless you set another interval with `CLAUDE_CODE_API_KEY_HELPER_TTL_MS`.

*What if the credential goes bad sooner?* A `401` or `403` on a request to the Anthropic API, sent directly or through an LLM gateway, triggers a rerun. From v2.1.246, Claude Code also reruns the helper before sending such a request when the cached output is a JWT that expired after the helper produced it. Both triggers apply only when the helper's output is the credential being sent and `ANTHROPIC_AUTH_TOKEN` isn't set.